**The goal is met or stuck, and other columns still have slack**

An eval loop whose main score has flattened may still have room elsewhere, in a guardrail metric or a perf field that no round has targeted. The one with the most headroom can become the analyzer's focus for another round, provided nothing already gained is lost. That round needs the user's consent, because the user chose the goal and may regard the work as finished. With no obvious room on any metric the loop ends, or it presents the best variant so far and asks. In `/claude-api hillclimb` for Claude-powered apps, this is changing the target.